**The `container.skills` list in the Claude Messages API**

`container.skills` is the part of a Claude Messages API request that specifies which Agent Skills Claude can use. Agent Skills extend Claude with specialized expertise for tasks such as creating documents. The `container` parameter takes an object, and its `skills` key holds a list of Skill entries. In the Python SDK, this argument to `client.messages.create` makes the PowerPoint Skill available:

```python
container={"skills": [{"type": "anthropic", "skill_id": "pptx", "version": "latest"}]}
```

The same request must also turn on the code execution tool, which Skills require.